List Sessions (`GET /v1/sessions`) is the beta Claude API endpoint that returns Managed Agents sessions. On Claude Platform on AWS, the complete curl request is:

```bash
curl https://aws-external-anthropic.$AWS_REGION.api.aws/v1/sessions \
    -H 'anthropic-version: 2026-10-21' \
    -H 'anthropic-beta: managed-agents-2026-04-01' \
    --aws-sigv4 "aws:amz:$AWS_REGION:aws-external-anthropic" \
    --user "$AWS_ACCESS_KEY_ID:$AWS_SECRET_ACCESS_KEY" \
    -H "x-amz-security-token: $AWS_SESSION_TOKEN" \
    -H "anthropic-workspace-id: $ANTHROPIC_AWS_WORKSPACE_ID"
```

The command combines a regional hostname, the version and beta headers, AWS SigV4 signing with the access key pair, the AWS session token, and the workspace ID.